Effective collaboration with AI rests on four competencies, according to Claude Academy's course "AI Fluency for small businesses". Each begins with the letter D: Delegation, Description, Discernment and Diligence. Together they form the base for AI Fluency, which the course defines as efficient, effective, ethical and safe use of AI, and the set is named the 4D Framework.